# Choosing a thinking setting by model and effort needs

These questions help a Claude API developer decide whether to turn thinking off or to use adaptive thinking. Adaptive thinking is what a request selects with `"thinking": {"type": "adaptive"}`. Effort is the level set in `output_config.effort`.

**Is the model Claude Mythos Preview?** Thinking can't be switched off there, because Claude Mythos Preview always thinks. For less thinking, omit the `thinking` parameter and choose a lower effort. An omitted `thinking` parameter gives adaptive mode on Claude Mythos Preview. For extended thinking on that model, set `thinking.type` to `"enabled"` and include `budget_tokens`.

**Does the work call for `xhigh` or `max` effort on Claude Opus 5, Claude Sonnet 5.5 or Claude Haiku 5.5?** Choose adaptive thinking, either by dropping `thinking` or by sending `{"type": "adaptive"}`. With thinking off, these models stop at `high`.

**Will effort move to a different level partway through the conversation?** A per-message effort change can be refused while thinking is off, with a 400 error that says "effort cannot change when thinking is disabled on this model". When that happens, there are two choices: use adaptive thinking, or take the change out and hold effort at its current level.

**Is one steady level of `high` or lower enough?** Thinking off is then available on the three models above. Send `{"type": "disabled"}` to Claude Opus 5 or Claude Haiku 5.5, and `{"type": "between_tools"}` to Claude Sonnet 5.5.